Can an agent's partial work still pass once a token limit has stopped it? On Anthropic's internal set of about 130 repository tasks, it seldom did. The passing counts among stopped attempts were 20 of 226 for Claude Fable 5.2, 9 of 117 for Claude Fable 5.1, and only 1 of 66 for Claude Opus 5.5. In every case the thing that stopped the attempt was a 16,384-token output cap, the lowest of the three caps Anthropic tested on that benchmark.